The Seats page in the Claude for government tenant admin portal lets a tenant administrator move seats between organizations that share a billing account. The move consists of two edits: lower one organization's allocation and raise the other's. Order matters when the account's pool has no seats remaining. In that case the reduction is saved first and the increase second.